Which ID goes first when Python code edits a Claude Enterprise group's membership depends on the direction of the change. Taking a person out leads with the `user_`-prefixed ID and names the group with `rbac_group_id=`. Putting a person in leads with the `rbac_group_`-prefixed ID and names the person with `user_id=`. In the Anthropic Python SDK's beta namespace, those two calls are `members.remove` and `members.add` on `client.beta.organization.rbac_groups`.

```python
client = anthropic.Anthropic()
group_id = "rbac_group_01UvWxYzAbCdEfGhIjKlMn"
user_id = "user_01AbCdEfGhIjKlMnOpQrSt"

client.beta.organization.rbac_groups.members.remove(user_id, rbac_group_id=group_id)
client.beta.organization.rbac_groups.members.add(group_id, user_id=user_id)
```